**Refusal fallback middleware: tokens are optional without streaming**

The client-side refusal fallback middleware (beta) in the Claude SDKs does not require a credit token to retry a non-streaming request. Every response with `stop_reason: "refusal"` is retried, whether a token came with it or not. Retries continue through the fallback list in order. If the list ends and the answer is still a refusal, the caller gets that last refusal unchanged.